Translating a paragraph, summarizing a text or answering a general-knowledge question draws only on what the model learned in training. A single question and answer with no side effects likewise leaves no operation to execute. Developers building these interactions on the Claude API can leave out tool use, the feature through which Claude asks the application or Anthropic's servers to run an operation.